The Geekbot integration for Claude covers more than standups and polls. Four of its tools deal with out-of-office entries: `create_out_of_office`, `list_out_of_office`, `edit_out_of_office` and `delete_out_of_office`. Two further tools, `get_current_user` and `list_team_members`, are also in its Claude marketplace listing. Geekbot is an assistant for Slack and Microsoft Teams, and this feature requires a Geekbot paid plan.